"I can't see it in the Console" is a complaint that the launch-your-agent skill's troubleshooting list explains through workspaces. The Console shows only the currently selected workspace, while Claude Managed Agents objects live in the workspace that the API key belongs to. The fix runs in four steps: open Settings → API Keys, find the key, switch to that key's workspace, and open Managed Agents.